Marisa maintains a Claude Code plugin that drafts release notes. Her test case has three checks, but one of them, whether the breaking change is mentioned, matters far more than the others, and she has been redoing the score by hand in a spreadsheet.

The `claude plugin eval` command (Claude Code v2.1.269 or later) handles this in the grader file itself. A grader is a pass/fail check on what Claude produced, stored as `graders/<name>.md` in the case directory. Its frontmatter sets a `type`, such as `llm` or `regex`, and can carry two optional fields. A `weight` makes that grader count for more of the run's score, so Marisa adds one to her breaking-change check. An `arm`, such as `arm: with-only` or `arm: both`, controls how the grader is scored against the baseline, meaning the runs made without the plugin loaded.